**Choosing `eventId` values in the MCP Events extension**

`eventId` identifies the upstream event behind a delivery and is assigned by the server. Under SEP-3415, the Model Context Protocol (MCP) Events extension (Final, created 2026-10-05), a server SHOULD reuse the upstream source's stable identifier when there is one, such as a Stripe `evt_*`, a GitHub delivery GUID, a Kafka offset or a Gmail message ID. An event that surfaces by more than one path, for instance a webhook emit and a poll backfill, then has one ID, and client deduplication works. A server SDK generates an `eventId` only if the author supplies none.